# Troubleshooting: installing Claude for Outlook for yourself

These entries cover problems that people meet when they install the Claude for Outlook add-in from its store listing.

## "Get it now" does nothing, or the same page comes back

**Likely cause:** the listing page is signed in with the wrong account. An Outlook add-in is installed on a mailbox, not on a device.

**Fix:** sign in to the listing page with the Microsoft account that you use in Outlook, then select "Get it now" again.

## The account is right, but the install still does not complete

**Likely cause:** your organization may restrict who can install Outlook add-ins. In Exchange Online, a user role called My Marketplace Apps controls whether people can install store add-ins for themselves.

**Fix:** ask your Microsoft 365 administrator either to assign you that role or to deploy Claude for Outlook to the organization.

## The install finished, but there is no Claude button

**First check:** open or select a message, then look in the place where your Outlook client puts the button. The location differs by client.

**Next:** desktop Outlook may not show the add-in right away. Restart Outlook if the button is still absent.

## Your Outlook account is Gmail, Yahoo, iCloud, IMAP, or POP

**Cause:** Claude for Outlook does not support these account types. It needs a mailbox on Exchange Online, through Microsoft 365. Mailboxes hosted on Exchange on-premises are not supported either.